**Should my Claude Code Skill install its dependencies system-wide?**

*I'm new to this and building a Skill for my team, stored in `.claude/skills/`. A global install seems simplest, since everything would just be there afterwards.*

Install them locally instead. Global package installation by Agent Skills is discouraged in Claude Code. A Skill is a set of instructions and optional scripts that Claude follows, and in Claude Code a global install could interfere with the user's own computer. Keeping installs local avoids that for each teammate who uses it. Write the Skill's instructions and scripts so they only install packages locally. The rule differs on the Claude API, where Skills cannot install packages during execution at all.